**Q: I keep seeing "workflow", "workflow run" and "dynamic workflows" around Claude Managed Agents. Are these three names for one thing?**

They are three related but distinct terms in Claude Managed Agents (beta). A *workflow* is a program, written by an agent, whose job is to run many agents and combine what they return. A *workflow run* is one workflow being executed. *Dynamic workflows* is the name of the feature that gives an agent the ability to write such programs and start runs of them.

So the feature enables the agent, the agent writes the program, and the run is that program in action. If an agent writes a program to review a set of contracts and then starts it, the program is the workflow and its execution is the workflow run.